**Why a plain string does not fit a Go search result's body**

Retrieved text usually lives in a Go `string` variable, and assigning it straight to the search result looks natural. The Anthropic Go SDK expects a slice of text blocks at that spot in a Claude API `search_result` block, the block used to pass retrieved text to Claude. Put the string in the `Text` field of an `anthropic.TextBlockParam`, place that in a slice, and assign the slice to the `Content` field of `anthropic.SearchResultBlockParam`:

```go
passage := "Refunds are processed within five days."
result := anthropic.SearchResultBlockParam{
    Source:  "https://docs.example.com/refunds",
    Title:   "Refunds",
    Content: []anthropic.TextBlockParam{{Text: passage}},
}
```